`MessageBatch.ProcessingStatus.ENDED` is the exit condition for polling a Claude Message Batches API batch in the Anthropic Java SDK. Until the status equals it, the loop pauses (60 seconds in this example) and then replaces `batch` with a fresh copy from `retrieve`. Afterward, `requestCounts().succeeded()` reports how many requests succeeded.

```java
while (!batch.processingStatus().equals(MessageBatch.ProcessingStatus.ENDED)) {
    Thread.sleep(60_000);
    batch = client.messages().batches().retrieve(batch.id());
}
System.out.println("Succeeded: " + batch.requestCounts().succeeded());
```